Stat tiles for headline metrics, comparisons shown as context lines, a tabular-nums table for grouped rows, a lower panel for the `business-pulse` snapshot with status pills (warn or critical) on watch-list items, and a single quiet footer line naming any data sources that are down: this is the layout of an HTML briefing in Anthropic's Small Business plugin. It follows `../../shared/artifact-style.md` and comes alongside the chat summary and workbook rather than in place of them. The skill specifying it is `report-pack`.